**Legal just told me our Business Associate Agreement is with Anthropic rather than with AWS. Does that change anything for Enterprise Frontier Safeguards on Amazon Bedrock?**

It changes a lot. A company that has a Business Associate Agreement (BAA) with Anthropic can't currently get Enterprise Frontier Safeguards (EFS) for its organization on Amazon Bedrock. EFS is the option that keeps retained prompts and responses in customer-controlled storage.

A BAA with your cloud provider works differently. The rule tied to it concerns the content of your traffic: EFS must not be used for traffic that includes protected health information (PHI), and having a BAA with the cloud provider doesn't lift that prohibition. So the counterparty matters: a BAA with Anthropic makes EFS unavailable to your organization on this platform for now, while a cloud provider BAA gives no permission to send PHI through EFS.